# Design note: a digest of changes to what members can reach

**Goal.** An admin wants a weekly digest of changes to sharing, browsing, project management and connector requests. The data comes from the Claude Compliance API (`GET /v1/compliance/activities`), where `ClaudeOrganizationSettingsUpdated` activities list changed settings in `updates`.

**Types selected.**

```python
DIGEST_TYPES = {
    "artifact_organization_wide_sharing_enabled",
    "artifact_outside_organization_invites_enabled",
    "artifact_public_browsing_enabled",
    "artifact_shared_browsing_enabled",
    "claude_security_manage_all_projects_enabled",
    "connector_requests_opted_in",
    "disabled_admin_request_types",
}

def pick(activity):
    return [u for u in activity.get("updates", []) if u.get("type") in DIGEST_TYPES]
```

**Sharing gets two lines.** The boolean `artifact_organization_wide_sharing_enabled` follows the artifact organization-wide sharing setting. A second boolean, `artifact_outside_organization_invites_enabled`, follows whether email invitations to an artifact may go to people outside the organization. The digest reports them separately because they are separate settings.

**Browsing also gets two.** Members' access to public artifacts and their creators in Explore is logged as `artifact_public_browsing_enabled`. Their access to a list of artifacts shared across the organization is logged as `artifact_shared_browsing_enabled`.

**The Claude Security line states its condition.** "Manage all projects", logged as `claude_security_manage_all_projects_enabled`, extends the reach of members who hold "Triage all projects". It lets them manage each project in their workspace and change the owner of any of them. Archived projects and projects not shared with them are in scope.

**Connector requests need both types.** The "Let members request connectors" switch yields `connector_requests_opted_in` only on its first activation. Turning it off afterwards, or on again, arrives as `disabled_admin_request_types`, with `enable_connector` joining or leaving the list. A digest that tracked only the opt-in type would miss those later toggles, so the set includes both. The digest checks whether `enable_connector` moved before calling such an entry a connector change.